**Briefing: the Taskaid plugin**

Taskaid is a task management plugin listed in the Claude marketplace at https://claude.com/marketplace/plugins/taskaid. The listing names Satria Technologies Private Limited as the maker, and the entry carries the label "Anthropic verified".

The description on the listing runs to two sentences: "Task management between you and your agents. Keep work, context and next steps connected across conversations and assistants."

The first sentence names the parties. Taskaid is presented as handling tasks between a person, addressed as "you", and the agents that the person works with. The word "agents" is plural, so the description pictures a user with more than one of them.

The second sentence says what is meant to stay linked and where. Three things are named: the work, the context and the next steps. According to the listing, these remain connected across two kinds of boundary, from one conversation to another and from one assistant to another.

Two organizations appear on the entry in different roles. Satria Technologies Private Limited is credited with making Taskaid, while Anthropic's name appears in the verification label.